Discovering that an eval's expected answers were generated by one of the two models being compared does not end the eval, but it changes how a Claude app should be graded. Matching outputs against those answers would measure resemblance to their author. One fix is to get a sample of the answers checked by a person before relying on them. The other, favored in `/claude-api build-eval`, is to move away from reference matching and grade with a rubric or a pairwise judge.